Drafting a tiered Social Studies lesson without first consulting a connected Learning Commons Knowledge Graph counts as a critical failure under the rules Anthropic's k12-teacher-skills repository sets for lesson differentiation. The required order is fixed: all Knowledge Graph queries come first, and writing comes afterward. The obligation depends on the connector, which gives Claude access to state academic standards, actually being connected. This requirement belongs to Step 2 of `k12-lesson-differentiation`, the skill that adapts a teacher's existing lesson into versions for students below, at and above proficiency level.